A plugin marketplace has an assistant that runs each submitted plugin's tests in the background, reads the log, and can pay the author a listing bonus. Plugin authors control what their tests print, so any sentence can end up in that log.

The assistant uses async tools on the Claude Messages API, which let a slow call return its output later. The stand-in tool in Anthropic's async tool loop tutorial returns a fixed summary. Real output, such as a test log, can carry text from outside the developer's control and has to be treated as untrusted. Anthropic's guidance titled "Treat tool output as untrusted" covers this case.

The payment tool raises a second concern. A tool that takes a risky step, such as a deploy or a payment, calls for the guidance titled "Handle async tool output safely". The marketplace has both conditions, so its developer follows both.